**The order of work, start to finish**

Before letting his team adopt a new drafting tool, a head of privacy named Olu wants to see each step it takes and where a human signs.

For the `pia-generation` skill in the privacy-legal plugin of Anthropic's anthropics/claude-for-legal repository, which writes Privacy Impact Assessments (PIAs), the workflow runs as follows:

- It loads the PIA house style (trigger, structure, depth, sign-off) from `~/.claude/plugins/config/claude-for-legal/privacy-legal/CLAUDE.md`.
- It checks whether a PIA is actually needed.
- It runs an intake of product-team questions.
- It writes the PIA in house format, including a privacy policy consistency check.
- It outputs the PIA with a conditions list and named owners, and routes it for sign-off.

The answer to Olu's second question is in the last step. Who signs is part of the house style loaded at the start.